**Q: We're rolling out the built-in Microsoft 365 connector in Claude Desktop on 3P. Where do the sign-in tokens end up, and will people have to log in every morning?**

The tokens stay on the user's own device. The local Microsoft 365 connector is a server that Claude Desktop runs as a process on each machine, and its Microsoft Entra tokens are saved there. Claude Desktop encrypts them using the operating system's secure storage.

Users won't be prompted each session, because the tokens survive app restarts. If you configure more than one connector entry in `managedMcpServers`, each entry keeps its own separate token store.